A new analyst on a logistics team has no personal login to the shipping database yet. In the team's Slack channel he watches a senior colleague tag `@Claude` for last week's late deliveries, and he assumes the same question would fail for him.

With Claude Tag, Anthropic's hosted Slack app, the person asking doesn't determine the credentials in a channel. There, Claude acts with credentials of its own: service accounts that an admin provisions. A query against a connected service runs with the channel's credentials no matter who asked. If an admin connected the database to that channel, the analyst's question and the senior colleague's question use the same access. He tags `@Claude` in the channel and asks. A one-to-one direct message is different, because it runs on his own claude.ai account and its connectors.